A product owner at a furniture retailer asked for the rewritten order system to round shipping fees differently from the old one, and the build notes say so. The comparison still flags the difference, and he asks who can mark it as accepted.

In the `modernize-verify` workflow of the Code Modernization plugin for Claude Code, a difference that the notes call intended is recorded by a person. Claude never records it, since the command forbids it to approve anything a person owns. There are three places to do it. The first is once per input, at the top of `fresh-cases.json`, the file listing outputs from inputs that development did not use. It maps an input id to a reason:

```
"approvedInputs": {"F23": "why"}
```

The second is `approvedDifference` inside a single case. The third is the table in `BASELINE.md`.